There are two different things a Claude API developer may want to switch off: thinking, or just up-front thinking. Sending `thinking: {type: "disabled"}` does the former, and sending `thinking: {type: "between_tools"}` does the latter. A model that refuses one of them answers with a 400 error, and a model that accepts it can still refuse at an effort level it doesn't allow with that setting. The Models API reports acceptance per model through the `supported` value under `thinking.types.disabled` and under `thinking.types.between_tools`.